After each board call, the secretary of a housing cooperative is left with a long transcript and members asking who agreed to do what. The sample `meeting-notes` skill addresses that job. It appears among the templates of the create-cowork-plugin skill, in the cowork-plugin-management plugin of Anthropic's knowledge-work-plugins repository.

The skill tells Claude to read the transcript file the user provided and write notes with five sections. Attendees lists all participants mentioned. Summary is a 2-3 sentence overview of the meeting. Key Decisions is a numbered list of decisions made. Action Items is a table with the columns Owner, Task and Due Date. Open Questions collects anything unresolved. Claude is told to write the notes to a new file named after the transcript with `-notes` appended.

The description lists triggers such as "summarize this meeting", "create meeting notes" and "extract action items from this transcript", or the user providing a meeting transcript file.